Tracy AI Interviewer, the AI interviewer from Qode that is listed as a plugin in the Claude marketplace, gives each interview participant a private link. The link is delivered by email, and the sending address is tracy@qode.world. The interviews themselves are one-to-one AI video and audio conversations, held separately with each participant.